**Q: Is the client the only side allowed to end an MCP stdio connection? I thought the server had to keep running until told otherwise.**

A: The server can end it too. The stdio transport of the Model Context Protocol (MCP), specification version 2026-07-28, says that a server MAY initiate shutdown, and it does so in two steps: it closes its output stream to the client, then it exits. This mirrors the client-initiated path, in which the client, having launched the server as a subprocess, closes the server's input stream and waits for the process to exit. MAY makes server-initiated shutdown an option for implementers rather than a requirement.